Luis edits build scripts at a game studio and wrote a handler that approves everything Claude tries. He still gets a confirmation prompt when Claude reads from the network share, and he assumes his handler is broken.

It may be working correctly. In Claude Code, a `PreToolUse` hook runs before a tool call, and returning `permissionDecision: "allow"` skips the permission prompt in most cases but not all:

* Actions that no mode auto-approves still prompt.
* Reads from network paths still prompt, which is Luis's case.
* Calls to tools that an Agent SDK app marks `always_ask` still need approval, unless the permission mode approves the call.
* `AskUserQuestion` and `ExitPlanMode` need `updatedInput`, the hook's replacement tool input, paired with `"allow"`.

Permission rules matter too. Deny and ask rules are evaluated regardless of what the hook returns, so Luis should check them whenever an allowed call is blocked or prompts.